**Code review: a latency benchmark for the Claude API in Python**

A teammate submitted the opening of a benchmark built on the `anthropic` Python SDK:

```python
client = anthropic.Anthropic()
MODEL = "claude-haiku-5-5"
# report one number: seconds until the reply is complete
```

**Comment 1: retries.** The client leaves retry handling to the SDK. The Claude latency optimization cookbook (November 2026) turns SDK retries off so that its own timing function can retry outside the timed window:

```python
# Retries are off so that timed_stream() can retry outside the timing.
client = anthropic.Anthropic(max_retries=0)
```

Please do the same, and put the retry logic in the timing helper.

**Comment 2: the starting point.** Nothing here shows that the chosen model can do these tasks. The cookbook compares `claude-opus-5-5`, `claude-sonnet-5-5`, and `claude-haiku-5-5`, and its baseline is Opus 5.5 at the default medium effort, because that setting gets most of its tasks right. A configuration that fails the work is not worth accelerating.

**Comment 3: one metric out of three.** Seconds until completion is time to last token (TTLT). Add time to first token (TTFT), the delay before any response appears, and output tokens per second (OTPS), the generation rate between the first and last token.

**Comment 4: settings to vary.** Model choice is one of several related levers. Effort can be tuned per request or per turn, and whether the model thinks is a choice too. Fast mode speeds up output. Of these three models the cookbook applies it to Opus 5.5 only, with a beta flag, where `kw` is the dictionary of request parameters:

```python
kw |= {"speed": "fast", "betas": ["fast-mode-2026-02-01"]}
```